**The Reciprocal Rank Fusion formula**

The Reciprocal Rank Fusion (RRF) formula calculates a score for each document returned by multiple search systems. Claude Academy's "Claude with Amazon Bedrock" course gives it as follows for merging vector search and BM25 results in a hybrid retrieval-augmented generation (RAG) pipeline:

```
RRF_score(d) = Σ(1 / (k + rank_i(d)))
```

Here `d` is the document, `rank_i(d)` is the rank of document `d` in the i-th ranking system, and `k` is a constant. The sum has one term for each ranking system.